Lifecycle hook scripts for a Claude Code self-hosted runner, such as the `post-session` hook, live in a directory that the operator chooses. No directory is configured out of the box. Tell the runner where the scripts are by setting `SELF_HOSTED_RUNNER_HOOKS_DIR` or by passing `--hooks-dir` with the path. Runners execute Claude Code cloud sessions on an organization's hosts, under the self-hosted environments public beta for Team and Enterprise plans.

```bash
export SELF_HOSTED_RUNNER_HOOKS_DIR=/etc/runner/hooks
```